# The MCP Inspector in the Python MCP SDK

An MCP (Model Context Protocol) server is normally used by an application, but while the server is being written its developer needs a way to exercise it alone. The Python MCP SDK ships with a tool for this purpose: the MCP Inspector, a built-in interface that runs in the browser and lets a developer debug and test the server in real time, with no full application connected.

Launching it takes two steps. The project's Python environment must be active first, and the project's README gives the exact activation command. The developer then passes the server file to `mcp dev`:

```bash
mcp dev mcp_server.py
```

In this command, `mcp_server.py` is the file that contains the server. The Claude Academy course "Building with the Claude API" describes what happens next: a development server starts on port 6277, and the command supplies a local URL. Opening that URL in a browser loads the MCP Inspector dashboard. The pictures and video in that course show version 1 of the inspector, while `mcp dev` now starts version 2, which needs Node.js 22.19 or later.

With the inspector available, work on a server settles into a short cycle of four activities:

1. Change the MCP server code.
2. Test individual tools through the inspector.
3. Verify the results, with no full application setup.
4. Debug any issues in isolation.

Because the tools are exercised one at a time from the browser, a developer who has just edited a single tool can look at that tool's behavior directly and then return to the code.